Marisol runs operations at a food bank and has thirty anonymous staff answers about AI sitting in a spreadsheet. She needs a one-page AI use policy that sounds like her colleagues wrote it. Anthropic's Claude Academy tutorial for nonprofits suggests letting Claude draft part of it. Because Marisol holds the Owner role, she can use the organization's Claude account before the policy is signed.

She pastes in the anonymous answers and asks for three things: short encouraged, ask-first and not-permitted lists in staff's own language, a suggestion of which connectors to approve first and which to hold, and a three-sentence "you said, we decided" paragraph showing staff how their input shaped the policy. Before any of it goes in the policy, she reviews the output with the signer, the leader who approves the policy.